**Recreating a deleted `HEAD`, `objects`, `refs`, or `.git` entry in Claude Code**

A new `HEAD`, `objects`, or `refs` entry that is a file, a link, or an empty folder can be deleted by Claude Code after a sandboxed command ends. Sandboxed commands are the shell commands Claude runs with Bash sandboxing on. The fix has two steps in a fixed order: close the Claude Code sessions in the folder that held the entry, then create the entry again. A new `.git` file or an empty `.git` folder that Claude Code deleted gets the same treatment.